**"The tunnel is at capacity": when to follow it in a token switch**

"The tunnel is at capacity" is the guidance to follow when the second tunnel client logs `at capacity` during a Docker Compose connect token switch on a Claude Enterprise MCP tunnel. It is not the first action. Begin by removing that client with `docker rm -f "$NEW"`, where `$NEW` is its container ID. Next, store the old token again if you can't correct the cause immediately. Then work through the capacity guidance, and repeat the switch only afterward.